If a browser toolset member call in the Claude API's beta Messages endpoint (POST `/v1/messages`) opened no tabs and changed no download's state, the right way to say so is to leave a field out, since an empty array falls below its one-item minimum. When something did happen (a tab opened, a download started or finished, a download failed or was cancelled), up to 200 entries describe it. The field in question is `state_changes` on the `browser_state` block.

```json
{"type": "browser_state", "tabs": []}
```

The block above reports no state changes.